**Why are the reports Claude Opus 5 saves so much longer than what my old model produced?**

*My agent writes a Markdown summary to disk after each job. Since switching to Claude Opus 5, those files have ballooned.*

That is a known tendency. Files that Claude Opus 5 writes to disk, including reports, Markdown documents and summaries, often come out longer than they did on prior models. This behavior is separate from how wordy the model is in conversation, so written deliverables need their own guidance. If your product ships documents that Claude authors, add an explicit length calibration to the prompt:

```text
Match the length of written documents to what the task needs: cover the substance, but do not pad with filler sections, redundant summaries, or boilerplate.
```